**Copied versus newly issued on a second Docker Compose host**

Four items travel from the first host, meaning the one set up first, to a host that joins a Claude Enterprise MCP tunnel: `docker-compose.yaml`, the `config/` directory, `data/tls.crt` and `data/tls.key`. One item has a different origin. An Owner or Primary Owner provides it on request, named for the new host, and it is saved in the deployment directory as `data/connect-token`. That item is the host's own connect token.